**Seasonal job ends in December. Archive it until next autumn?**

*Our Claude Managed Agents deployment watches holiday inventory. I'd like it out of the way for nine months and figured archive is the long-term version of pause.*

Pause it instead. Archiving a scheduled deployment in Claude Managed Agents (beta) is a terminal action: the schedule stops and the deployment becomes immutable, so you could neither restart it nor edit it next autumn. Pausing suppresses the scheduled triggers and is reversible.

```
POST /v1/deployments/{deployment_id}/archive   # terminal
POST /v1/deployments/{deployment_id}/pause     # reversible
```

When the season returns, send `POST /v1/deployments/{deployment_id}/unpause`, and the deployment resumes from its next occurrence. Reserve archive for a deployment whose schedule you will never want back.